An event volunteer has dozens of boards to prepare and asks whether raising the transfer speed would shorten each firmware write. The m5-onboard skill in Anthropic's cwc-makers plugin says not to. Its `flash.py` runs this esptool command:

```
esptool write_flash 0x0 <image>
```

On boards with a UART bridge chip it uses 460800 baud. On native-USB ESP32-S3 boards it uses 115200 baud with `--no-stub`. It never uses 921600 on either kind. According to the skill, the CH9102 bridge loses sync on `erase_flash` at 921600, a failure the skill describes as "not theoretical". On native USB, the path where esptool's stub raises the baud rate produces "Lost connection" in the middle of a flash. The skill calls 115200 no-stub counterintuitively faster end-to-end because it never fails, so the volunteer should leave the rates unchanged.